When the IT team at a ballroom-dance studio chain renamed its service mailboxes, nobody updated the self-hosted Claude Managed Agents server that sends alert emails through one of them. The developer who maintains it searches the server log and finds `the server answered 535`.

That message points to the login that the Managed Agents server presents to the mail server. The fix is to correct `mail.username` or the password. The user name is a setting, and the password lives in the `CMA_MAIL__PASSWORD` environment variable, so both places deserve a look. In this case the renamed mailbox makes `mail.username` the likely culprit. The developer enters the new name and restarts the server, which is required after a settings fix. The `check-mail` command also displays this error.